**Q: How does the Clinical Trial Forecast skill keep its reports from sounding more certain than the evidence allows?**

Its style guide, part of Anthropic's `anthropics/life-sciences` repository, has a calibration rule with four parts. Certainty words such as "will", "cannot" and "unreachable" are banned on estimates and on medium- or low-confidence evidence. Every headline claim carries a confidence level, written H/M/L for high, medium or low, along with its load-bearing assumption. Derived numbers are given as ranges, not points. Finally, the text may not be more confident than the material it rests on.